Before committing a week to an integration, a site reliability engineer at a travel company wants one terminal command that proves he can retrieve the members of the company's Anthropic organization. He has the organization's UUID and a compliance API key.

A single curl call to the Claude Compliance API's List organization users endpoint does it. He stores the UUID in `ORG_UUID` and the key in `ANTHROPIC_COMPLIANCE_API_KEY`, then runs:

```bash
curl https://api.anthropic.com/v1/compliance/organizations/$ORG_UUID/users \
    -H 'anthropic-version: 2026-10-21' \
    -H "Authorization: Bearer $ANTHROPIC_COMPLIANCE_API_KEY"
```

The UUID fills the `org_uuid` path parameter, the first header sets `anthropic-version` to `2026-10-21`, and the second sends the compliance API key as a Bearer token. A 200 response contains `data`, `has_more` and `next_page`. Since the command sets no `limit`, it returns at most 500 members.